**Finding approvals and reminders for a Centralized Management setup**

When an organization's approval of its parent's Centralized Management setup changes, or its administrators receive a reminder to approve, the event lands in the Claude Compliance API activity feed. Both cases share a single activity type. To learn which parent is running the setup, read `parent_organization_id`, whose values look like "parent_org_01HX...". In results from `GET /v1/compliance/activities`, these entries carry the following type:

```json
{ "type": "parent_organization_centralized_management_organization_updated" }
```